**Update Bundle Repositories: moving a repository between lists**

Update Bundle Repositories, in the beta Claude Tag API for Claude Enterprise organizations, moves a repository between a Bundle's write access list and read-only list only when the request carries both lists. With one list alone, an added entry (one that a current read doesn't return in that list) can't cover a repository that the Bundle holds in the other list.

For a Bundle whose only entry is write access to `acme/api`, this body makes it read-only:

```json
{
  "repositories": [],
  "read_only_repositories": ["acme/api"]
}
```